A bakery owner connects her payroll and bookkeeping tools to Claude and wonders what happens to all the staff details those tools hand back when she only wanted a report. She is using Anthropic's small-business plugin, from the GitHub repository anthropics/knowledge-work-plugins. The plugin has a file shared by all of its skills, small-business/shared/personal-data.md, which sets a single rule: "use a field to do the work, never reproduce it." A field here is one piece of a record, such as a date of birth or an account number. The file's reason is that connected payroll, HR, tax, ledger, payments and support systems return more about a person than any deliverable needs. Because the rule is the same in every skill, it holds whichever skill handles her request.